**`BetaBrowserFindConfig` and related config objects**

`BetaBrowserFindConfig` is an object in the Claude API's beta Messages reference that holds config overrides for the browser toolset's `find` action. Other browser actions have counterparts of their own. Among them, `BetaBrowserFormInputConfig` holds the overrides for `form_input`, and `BetaBrowserGetPageTextConfig` holds those for `get_page_text`.

```
BetaBrowserFindConfig         find
BetaBrowserFormInputConfig    form_input
BetaBrowserGetPageTextConfig  get_page_text
```